Hana tests keyboard navigation on a library's catalogue site. She wants focus to jump forward twelve times through the page's links, and she would rather not spell out the same key name twelve times.

The `BrowserKeyInput` object, used by the browser `key` action in the Claude Messages API, has a field for that. `text` is a string with the key, chord or space-separated sequence to press. `repeat` is an optional number saying how many times to repeat it; it defaults to 1 and accepts values from 1 through 100. `tab_id` is also optional and selects the tab, with the active tab used when it is missing. Hana's input:

```json
{
  "text": "Tab",
  "repeat": 12
}
```

A `repeat` of 0 or of 150 falls outside the allowed range.